Whether the undrafted gap in the content calendar is shrinking is the measure owners use, according to Anthropic's Small Business plugin. The gap is the date from which nothing has been drafted, reported in a line such as `Gap starting:               Jul 7 — nothing drafted`. Claude is instructed to show it next to the count of posts published since the previous run and the count still scheduled, after opening the existing calendar and before suggesting new content. This three-part status check opens every run of the social-content-engine skill.